**A monthly bill of $400 or $200**

Fifty million input tokens and ten million output tokens in a month cost $400 on the Claude API's default choice, `claude-opus-5-6`: $200 for input at $4.00 per 1M tokens and $200 for output at $20.00 per 1M. At $2.00 input and $10.00 output per 1M, the same token counts come to $100 plus $100, or $200. Those lower rates belong to `claude-sonnet-5-6`, the model recommended for high-volume production workloads.